**Q: I expected Access Transparency to be a toggle I could enable and disable as needed. Why did it come on when I enabled Enterprise Frontier Safeguards for a workspace?**

Enabling Enterprise Frontier Safeguards (EFS, in beta) for a workspace is one of its triggers, and attaching a customer-managed encryption key to a workspace is another. Both apply on Claude Platform, Claude Models on Google Cloud (Anthropic managed) and Claude Platform on AWS, and each affects only the workspace you changed. On the first two platforms, turning off Anthropic Human Review for a workspace has the same effect. Access Transparency records Anthropic personnel access to the data it covers, and you can't turn it off once it's on. Different rules apply in an organization carrying customers' traffic if you offer EFS to customers.